A QA engineer compares the version label in her Plugin's manifest with the label returned after an upload. Her check fails twice: `"v1.4.0"` came back as `"1.4.0"`, and `"latest"` came back as null.

Both results are correct. In the Claude Plugins API (Claude Enterprise organizations only), Create Plugin Version returns a `PluginVersion` whose `manifest_version` is the manifest's `version` normalized for display. One leading `v` or `V` is dropped. The result is returned only if it is 1 to 64 characters long, starts with a digit, and uses only ASCII letters, digits, `.`, `+` and `-`. Anything else yields null.

She updates the check to strip one leading `v` or `V` before comparing. She also asks authors to write labels such as `1.4.0` in `.claude-plugin/plugin.json`, since a word like `latest` does not start with a digit.